A museum is launching several campaigns, and its database administrator, Lorenzo, needs a new custom field with a set of choices, plus changes to the rules that automate gift handling.

The Chariot plugin for Claude lets users manage the custom properties and policies that automate a donation pipeline, and its tool list has entries for both. For properties it lists `create_property`, `assign_property` and `delete_property`. For enum options it lists `create_enum_option`, `bulk_create_enum_options` and `delete_enum_option`, so there is both a single and a bulk creation tool. For policies it lists `add_policy_section`, `add_policy_clause` and `delete_policy`. Judging by those names, Lorenzo's new field falls to the property tools, its choices to the enum option tools, and his rule changes to the policy tools.